**We run on Claude Platform on AWS. Do I just point the usual bearer-key curl command at a different host to list environments?**

The host changes, and so does the authentication: the documented request is signed with AWS SigV4 credentials and has no bearer API key. This is the call for the beta List Environments method:

```bash
curl https://aws-external-anthropic.$AWS_REGION.api.aws/v1/environments \
    -H 'anthropic-version: 2026-10-21' \
    -H 'anthropic-beta: managed-agents-2026-04-01' \
    --aws-sigv4 "aws:amz:$AWS_REGION:aws-external-anthropic" \
    --user "$AWS_ACCESS_KEY_ID:$AWS_SECRET_ACCESS_KEY" \
    -H "x-amz-security-token: $AWS_SESSION_TOKEN" \
    -H "anthropic-workspace-id: $ANTHROPIC_AWS_WORKSPACE_ID"
```

Your region appears twice, in the hostname and in the `--aws-sigv4` string. The access key ID and secret go in `--user`, the session token goes in `x-amz-security-token`, and `anthropic-workspace-id` carries the workspace ID.